Knitters ask a pattern-design assistant on Claude Mythos 5.2 for revision after revision, and a tool renders each one as a stitch chart. The developer attaches every chart to an ordinary user message and later wants the outdated ones gone.

Placement decides whether that is possible on the Claude API. An image in a plain user turn has no server-side way to be pruned. Deleting it on the client is an edit, and under preserved thinking, which binds each `thinking` block to the messages before it, that edit loses the later reasoning or fails the request.

The chart belongs inside the `tool_result` of the rendering tool. Server-side context editing can clear old tool results, and the images within them, without the client changing anything it sent, and that clearing does not count as an edit. The same placement suits images that a tool fetches.